# Worked example: one checkpoint, a key rotation and a pause

This timeline follows an organization that checks its Access Transparency transparency log (beta) with `axt-verify`, Anthropic's open-source verifier. A checkpoint is a signed statement that commits to every log entry so far, and a consistency proof shows that a later log extends an earlier checkpoint.

**Month 1.** The daily job adds `--save`, which writes the verified checkpoint verbatim. The team copies it into storage it controls, the strongest evidence it can hold.

```bash
axt-verify --org "$ORG_UUID" --state "$STATE_FILE" --save month1.checkpoint run
```

**Month 3.** A run with `--from month1.checkpoint` makes the log prove that it still extends the archive. Verification would fail if no consistency proof led from the archived tree size to the served checkpoint.

**Month 5.** Anthropic carries out a planned signing-key rotation, and the team upgrades `axt-verify` on the switch date. Its saved checkpoint remains a valid starting point, because the append-only proof is independent of the key that signed it. One checkpoint under the new key, together with a consistency proof from the saved one, covers all earlier entries.

**Month 7.** The organization stops using Access Transparency. Nothing is deleted, and the same endpoints still serve the log, so the job keeps running.

**Month 10.** Access Transparency is enabled again. The existing log continues, and consistency proofs span the gap.

**Month 11.** The team tests the oldest archive. Earlier keys stay in the verifier key set, so the archive still verifies, but its signing key has rotated out. The team therefore passes it with `--from-trusted` in place of `--from`:

```bash
axt-verify --org "$ORG_UUID" --state "$STATE_FILE" --from-trusted month1.checkpoint run
```